If the `ant` CLI refuses to sync a Claude Managed Agents (beta) agent, one cause is an update made outside the agent's files, such as a direct call to `POST /v1/agents/{id}`. That endpoint is the usual way to modify an agent, but not one that is managed from version-controlled files. For those, the change goes into the file, followed by another run of `ant apply`.